**I'm new to this. We want Zoom Phone living inside our CRM, and I don't know what the pieces are or what order they go in. Does the Zoom plugin for Claude lay out an architecture?**

It does. The "Zoom Phone Smart Embed CRM Integration" guide in the partner-built Zoom plugin, part of Anthropic's knowledge-work-plugins GitHub repository, gives a core architecture in five steps:

1. Authenticate users/admins with OAuth.
2. Embed Zoom Phone in the CRM side panel.
3. Capture events from Zoom Phone Smart Embed and correlate them to CRM records.
4. Fetch call history and call element details from the Zoom Phone APIs.
5. Store call outcomes, notes, and follow-up tasks.

Authentication comes first and storage comes last. Smart Embed events arrive in step 3, while call history and call element details are fetched from the Phone APIs in step 4.